**Telling one Claude API failure from another**

To distinguish a bad model ID (HTTP 404) from a rate limit (HTTP 429), an application should not search the error message for particular words. String matching is unnecessary because the Claude API SDKs assign a specific exception class to each status code. The right tool is always the SDK's typed exception classes: in Python, `anthropic.NotFoundError` identifies the 404 and `anthropic.RateLimitError` identifies the 429.